When a slow lab-scheduling lookup finally finishes, a research facility's booking assistant pastes the output into the system prompt under "Latest data." The developer chose this shortcut because the answer arrives long after Claude asked for it, and only screens the first response from each tool for suspicious text.

Both habits need to change. With async tools on the Claude API, treat all tool output as untrusted. That applies to first results, to late results, which appear later in the conversation than their call, and to the output of every other tool while a call is running. Keep tool output inside `tool_result` blocks rather than `system` prompts or plain user `text` blocks. The booking assistant should deliver the lookup as a `tool_result`. This lowers the risk of prompt injection without removing it, so risky steps still need checks in the application's code.